**Doesn't `apt` verify signatures for me? Why would I check the offline Claude Desktop `.deb` by hand?**

`apt` doesn't check the signature of a file that you download, so verifying the offline Linux package of Claude Desktop on third-party (3P) falls to you. Do it on the internet-connected computer where you downloaded the `.deb` and its `.asc` signature file, which needs `gpg` 2.4.1 or later. Fetch Anthropic's signing key, import it and verify:

```bash
curl -fsSLO https://downloads.claude.ai/claude-desktop/key.asc
gpg --import key.asc
gpg --assert-signer 31DDDE24DDFAB679F42D7BD2BAA929FF1A7ECACE \
  --verify claude-desktop-offline.deb.asc claude-desktop-offline.deb
```

Continue only if `gpg` prints both a good signature from "Anthropic Claude Code Release Signing <security@anthropic.com>" and the asserted signer line with that fingerprint. Stop if it says that the key is revoked or expired.